Why would a Claude API message request fail when an earlier request that referenced the same uploaded file worked? One cause to check is timing. Consider a Go program that uploads a file to the Claude Files API with `ExpiresInSeconds: anthropic.Int(3600)` and references its `file_id` two hours afterward. The one-hour lifetime has run out, and a message that references an expired file fails. The mechanism is Files API expiry, visible in the Claude API Go SDK (1.65.0 or later) as the `ExpiresAt` metadata field.